The starting `SYSTEM_PROMPT` in `config.py`, a dig-deeper prompt that tells the agent to review interaction history, check playbooks and interpret the data, typically yields the rating "At-risk (despite strong usage)" for account A-2201 in the account-intelligence breakout of Anthropic's Agent SDK workshop. The answer has four parts: health, signals, risks and a recommended play. Under risks, the agent flags the departure of executive sponsor David Oyelaran, which the churn-signals playbook treats as the #1 leading indicator.